**Q: I learn best from working projects. Any end-to-end samples of dynamic workflows in Claude Managed Agents?**

Two complete ones exist, and both write their results to a memory store.

- **Knowledge wiki with a dynamic workflow** is a quickstart on GitHub. Its workflow run, the background execution of a multi-agent program, takes source documents and builds a wiki from them in a memory store: https://github.com/anthropics/claude-quickstarts/tree/main/managed-agents/knowledge-wiki
- **Dreaming with a dynamic workflow** is a recipe in the Claude Cookbook. Its run distills transcripts of past sessions into a memory store: https://platform.claude.com/cookbook/managed-agents-cma-dreaming-with-a-dynamic-workflow

Managed Agents is in beta. Dynamic workflows are switched on through the `multiagent_20261001` type, which Amazon Bedrock doesn't offer.